**Q: What calls join, leave and inspect a session in the Zoom Video SDK for Linux, and what do they return?**

A: Four methods on `IZoomVideoSDK`, the SDK's main C++ interface, handle session management. `joinSession` takes a `ZoomVideoSDKSessionContext` reference and returns an `IZoomVideoSDKSession*`, a pointer to the session information interface. `getSessionInfo()` returns that same pointer type. `leaveSession` takes a bool named `end` and returns a `ZoomVideoSDKErrors` value, and `isInSession()` returns a plain bool.

```cpp
virtual IZoomVideoSDKSession* joinSession(ZoomVideoSDKSessionContext& params) = 0;
virtual ZoomVideoSDKErrors leaveSession(bool end) = 0;
virtual IZoomVideoSDKSession* getSessionInfo() = 0;
virtual bool isInSession() = 0;
```

Of the four, only `leaveSession` returns an error code.